Before announcing a rollout to forty developers, a team lead wants proof that the Claude apps gateway loaded the certificate she uploaded to the identity provider (IdP) and not a stray test file.

With certificate client authentication (`private_key_jwt`, Claude Code v2.1.284 or later on the gateway server), the boot log gives her that evidence. After a restart she looks for a line like this:

```text
[gateway] 2026-10-01T23:07:40.512Z info oidc: client authentication private_key_jwt; certificate CN=claude-gateway, SHA-1 thumbprint DE92821854EE8BAA1D98C758FAA04AABE80B9F57, expires Oct  1 23:07:31 2027 GMT
```

The line shows the certificate's subject, its SHA-1 thumbprint and its expiry. She compares the thumbprint with the one that the IdP shows for the uploaded certificate. One more step confirms that the IdP accepts the certificate: she has one developer sign in through the gateway.